`token_url` and `grant_type` sit in the `exchange` block of the `oauth_exchange` credential supplier, which a self-hosted Claude Managed Agents server uses to get short-lived model gateway tokens:

```yaml
exchange:
  token_url: "https://login.example.com/oauth2/token"
  grant_type: "urn:ietf:params:oauth:grant-type:jwt-bearer"
```

By default, the OAuth token endpoint at `token_url` receives `grant_type` and the assertion (the signed statement from your callback) and nothing else. When the endpoint requires more, extend the block with `client_id`, `scope`, `params`, or `auth`.